**Q: Honestly, for our Zoom Video SDK token backend I was going to issue long-lived tokens and return a generic failure when the request is bad. Would that pass the Zoom plugin's test spec?**

It would fail on both counts. The Video SDK Token Contract Test Spec, in the partner-built Zoom plugin in Anthropic's knowledge-work-plugins repository, has four required backend assertions, and that plan breaks two of them.

One says the token TTL (time to live, how long the token remains valid) must be short-lived and policy-compliant, which rules out long-lived tokens. The other says invalid input must return a structured 4xx error payload, so a bad request needs a client-error status with a structured body rather than a generic failure. The remaining two assertions concern signing from server config and keeping secret material out of the response.